The connector-neutrality rule of Anthropic's small-business plugin says capability limits are "stated as capabilities, not as judgments." Where a connector cannot do part of a skill, the skill should say in one line what it cannot do and what happens instead, with no comparison to another vendor. The file gives three real limits as examples: MYOB holds no cash balance; a read-only ledger cannot post a journal; and Zoho Books holds no bill object, no bank feed and no report endpoints.